**What's the bare minimum I have to send to create a Managed Agents session?**

Two parameters are required. `agent` is a string or object that references an agent you created beforehand, and `environment_id` is a string naming the environment, the template used to provision the container. A minimal TypeScript call is:

```ts
const session = await client.beta.sessions.create({
  agent: agent.id,
  environment_id: environmentId,
});
```

The remaining seven parameters are optional: `title`, `resources`, `initial_events`, `vault_ids`, `budget`, `async_tools` and `metadata`. Decide on a few of them before making the call, though. `async_tools` and `vault_ids` are create-only, a `budget` can't be added to a session that started without one, and memory stores in `resources` can be attached only at creation.